While auditing a payments service with many parallel agents, Amara noticed the words `Large workflow` appear on the progress line in the task panel, just below the input box. She stepped away, assuming Claude Code had halted and was waiting for her approval. It hadn't.

That message is the warning Claude Code attaches to an unusually big dynamic workflow, the script that orchestrates many subagents. It appears when the workflow schedules more than 25 agents, or when its projected token total passes 1.5 million. The warning is advisory, so the run is neither paused nor limited. It points to `/workflows`, where Amara can stop the run herself. Two settings change when the warning shows: a size guideline she chooses herself replaces the 25-agent threshold with its own agent count, and sessions with ultracode on don't display it.